**The `/checkpoint` endpoint of the transparency log, with curl**

The `/checkpoint` endpoint under `/v1/compliance/transparency_log/` serves the newest checkpoint of an organization's Access Transparency transparency log (beta). A checkpoint is a signed statement that commits to every log entry so far. The request is a `GET` authenticated with a Compliance Access Key:

```bash
curl --fail-with-body -sS \
  "https://api.anthropic.com/v1/compliance/transparency_log/checkpoint" \
  -H "x-api-key: $ANTHROPIC_COMPLIANCE_ACCESS_KEY" \
  -H "anthropic-version: 2026-10-21"
```

The result must never be cached. A stale checkpoint hides how large the log currently is, which makes newly served events look uncovered.